**Research preview status of Claude Code channels**

Channels, the MCP servers that push events into a running Claude Code session, are a research preview feature. The `--channels` flag syntax and the protocol contract may change based on feedback. While the preview lasts, neither `--channels` nor `--dangerously-load-development-channels` is listed in the output of `claude --help`. Both flags work despite being unlisted. Issues and feedback go to the Claude Code GitHub repository.